**Q: To learn why we lose deals, I figure our sales team's CRM notes are the most reliable data. Does the competitive-brief skill agree?**

It does not. The competitive-brief skill in Anthropic's product-management plugin describes CRM notes from the sales team as available immediately but biased. It rates customer interviews held shortly after the decision as the most valuable and least biased source. Two more sources complete its list: churned customer surveys or exit interviews, and prospect surveys for lost deals.

All four feed win/loss analysis, which reveals why you actually win and lose deals. The skill calls that analysis "the most actionable competitive intelligence."